Last year's tax figures appear in an advisor's estate brief as the source system reported them, with no recalculation. They serve as context and do not amount to a plan, so the brief makes no recommendation about a conversion, a harvest, a gifting move or a filing position. The rule behind this treatment of the prior-year look-back is "No tax advice or tax strategy," set for Claude by the estate-and-tax-brief skill in Anthropic's Claude for Financial Advisors plugin.